`generate-account-plan` in the partner-built Common Room plugin treats web search as supplementary. When Common Room data on the account is rich, the command tells Claude to skip the search. When the data is thin, or when the user requests it, Claude searches for recent company news from the last 30 days. The topics listed are funding, acquisitions, product launches, leadership changes and competitive moves.